Sailors get morning briefings from a marina's assistant. After Claude refuses a request, the Python service resends it to another model with the refusal's discount token. The developer plans to discard that token on any error and asks whether a "temporarily unavailable" response counts as a rejection.

It does not. In fallback credit, a Claude API beta behind the header `fallback-credit-2026-07-01`, a 529 error saying that redemption is temporarily unavailable keeps the token, and the SDK retries that error itself. Dropping the token at that point would give up cache read pricing and pay the normal price.

Moving to a simpler retry is reserved for 400 errors. In the Python SDK that means catching `anthropic.BadRequestError` and nothing broader around each attempt. After a 400, the service goes from continuing the partial response to the original messages with the token, then to no token, unless server tools have run.